**Sending client credentials in a server-side Zoom token exchange**

When a server exchanges a Zoom authorization code for tokens, it can present its client credentials by joining the client ID and client secret with a colon and base64-encoding the result. The example in the Zoom plugin's guide to PKCE (Proof Key for Code Exchange), in Anthropic's knowledge-work-plugins repository, does this with `ZOOM_CLIENT_ID` and `ZOOM_CLIENT_SECRET` on its POST to `https://zoom.us/oauth/token`. Its body is declared as `Content-Type: application/x-www-form-urlencoded`, and the encoded credentials travel in an `Authorization: Basic` header.

```javascript
'Authorization': `Basic ${Buffer.from(
  `${process.env.ZOOM_CLIENT_ID}:${process.env.ZOOM_CLIENT_SECRET}`
).toString('base64')}`
```